Elena, a new hire on a payments team, can't get a prompt through Claude Code on her company laptop. It says:

```text
Your organization's settings need an update. Ask your administrator to fix the API key helper configuration.
```

Claude Code refused the request and didn't send her claude.ai login. The fix belongs to her administrator, who replies by asking which managed settings her machine has. Elena has no idea where to look.

The `/status` command answers that. She runs it at the Claude Code prompt and copies the `Setting sources` line, which tells the administrator which managed sources are on the machine. If a `Skipped sources` line or a `Partly applied sources` line appears, she copies that too and sends everything along with the error text.